Your App Store privacy details deserve a check if your iOS or macOS app calls Claude Opus 5.6 or a Claude Fable model, because those models require data to be retained for 30 days. Calling them from such apps became possible on January 5, 2027, and the change applied to apps that use App Attest.